**Q: So I resumed an Agent SDK session on a second host and the main chat came back, but the subagent transcripts didn't. They are definitely in my store. Why?**

Check whether your `SessionStore` implements `listSubkeys`. The Claude Agent SDK calls this optional method during resume to discover subagent transcripts, which are stored under keys that have a `subpath` such as `subagents/agent-<id>`. If the method is undefined, only the main transcript is restored, even when the subagent entries were written. The TypeScript signature takes the project key and session ID and returns strings:

```typescript
listSubkeys?(key: {
  projectKey: string;
  sessionId: string;
}): Promise<string[]>;
```

In Python the method is `list_subkeys`, which takes a `SessionListSubkeysKey` and returns `list[str]`.